**New to scripting Claude Code. Do I need `--input-format stream-json` to pipe some ordinary text into it?**

No, leave that flag off. By default, `claude -p` (Claude Code's non-interactive mode) takes a plain-text prompt from stdin:

```bash
echo "your question" | claude -p
```

Adding `--input-format stream-json` changes what Claude Code expects: every message on stdin must then be one JSON line terminated by a newline. If you feed it something else and more than 268,435,456 characters arrive without a newline, Claude Code v2.1.257 and later exits with code 1 and the error `stream-json input carried over 256M characters with no newline`. For plain text, remove the flag and run the command again.